**Forum thread: "Can I validate a stored MCP OAuth credential?"**

*Question.* My Python service uses Claude Managed Agents and keeps logins for two MCP servers in a vault. I have a credential ID in my database. Is there a call that validates it, and why does every URL want a vault ID as well?

*Accepted answer.* Taking the second part first: a credential is an individual secret stored within a vault, and the API addresses it through that parent. All credential paths open with `/v1/vaults/{vault_id}/credentials`, so keep the vault ID in your database beside the credential ID.

Validation exists as the McpOauthValidate operation. Give it both IDs:

```
POST /v1/vaults/{vault_id}/credentials/{credential_id}/mcp_oauth_validate
anthropic-beta: managed-agents-2026-04-01
anthropic-version: 2026-10-21
x-api-key: <key>
```

The feature is in beta, hence the first header; `2026-10-21` is one example of a version value.

Check which kind of credential you stored. A vault accepts two kinds for MCP authentication: an OAuth credential, which gets refreshed automatically, and a static bearer token. McpOauthValidate is for the OAuth kind, one credential per call.

*Follow-up.* Where is the everyday management in the SDK?

*Reply.* In Python, vaults are at `client.beta.vaults` and the secrets inside them at `client.beta.vaults.credentials`. Both expose `create`, `retrieve`, `update`, `list`, `delete` and `archive`, and TypeScript uses identical names. To find your credentials, use `client.beta.vaults.credentials.list`, then `retrieve` for one credential's metadata. Should you port the service to Go, vaults move to `client.Beta.Vaults`, with `New` in place of `create` and `Get` in place of `retrieve`.